`403 Forbidden` from Claude in Microsoft Foundry can indicate that the Azure account making the request lacks the necessary permissions. Permissions are granted through Azure role-based access control (RBAC). The fix is to make sure an appropriate role is assigned to the account, with **Foundry User** and **Cognitive Services User** being two examples of suitable roles.